A real-estate listing tool's developer counts the agent's turns and expects model traffic to match. A colleague warns that a tool-heavy agent can trigger more model requests than its visible turns, and the developer wants to know where those would come from.

The permission policy is one place to look. On Claude Managed Agents for Amazon Bedrock (beta), the agent toolset and MCP toolsets default to the `auto` policy when none is set and `auto` is available. Under `auto`, a tool call can run without approval, wait for it, or be denied, and Claude Managed Agents can send extra model requests to evaluate the call.

AWS operates and bills the service. The Charges section of AWS's guide to Claude Managed Agents explains how AWS charges for these requests. To confirm that `auto` applies, read the toolset's `default_config.permission_policy` in the response when you create or update the agent.